**Our coding assistant depends on Claude remembering why it chose an approach twenty turns ago. Can we still mix models?**

Yes, but mix them between conversations. When the product needs the earlier reasoning on every turn, keep each conversation on the Claude model that produced its `thinking` blocks and pick a different model only when a new conversation starts.

If some turns have to go to an older model, accept the cost: where that model cannot read the newer model's blocks, the Claude API drops them for the turn, reports `model_binding_mismatch`, and the turn runs without that reasoning. No history edit recovers it there. It is a product choice between the older model on those turns and the newer reasoning on them, so count the affected conversations and turns before deciding.